One possible defense against an attacker who poses as an MCP (Model Context Protocol) client, by borrowing its metadata URL and localhost port, involves a backend service run by the client's developer. The service would take in signatures produced by the platform and hand back a JWT, which then serves as the `private_key_jwt` authentication for `token_endpoint_auth_method`. The signatures would come from iOS DeviceCheck or Android Play Integrity, which are not available everywhere. SEP-991 (created 2025-07-07, preserved as a finalized record) describes this platform-specific attestation approach for Client ID Metadata Documents.